# Troubleshooting: cma-dispatcher exits non-zero right after starting

**Symptom.** `cma-dispatcher serve`, the loop that dispatches Claude Managed Agents (CMA) work items to Kubernetes sandbox pods, exits before it begins polling.

**Check the required variables.** `ANTHROPIC_ENVIRONMENT_KEY`, `ANTHROPIC_ENVIRONMENT_ID` and `ANTHROPIC_BASE_URL` are all required and can only arrive through the environment, since none has a flag. `ANTHROPIC_BASE_URL` has no default either, so set it to `https://api.anthropic.com` or to your custom API base URL.

**Check the shape of the base URL.** Both `serve` and `preflight` reject a bad `ANTHROPIC_BASE_URL` before sending any request, and they do not print the value, so inspect it yourself. Two shapes are refused: a value that is not a URL with a host, and a value with an `@` after a `/`, `?` or `#`.

A raw special character in a user name or password ends the host early. `http://user:123/rest@host` reads as host `user`, port 123. Encode these characters:

| Position | Character | Write as |
|---|---|---|
| user name or password | `/` | `%2F` |
| user name or password | `?` | `%3F` |
| user name or password | `#` | `%23` |
| after the host | `@` | `%40` |

The last row explains why `http://host/@tenant` is refused: its host cannot be told apart from such a user name.

**Check the startup call.** The dispatcher exits unless `work/stats` succeeds for `ANTHROPIC_ENVIRONMENT_ID` at `ANTHROPIC_BASE_URL`. No retry against another host follows a failure.

**If an error quotes a URL without your credentials,** that is expected. A user name and password written ahead of the host are left out of the dispatcher's own requests, and therefore out of errors quoting a request's URL. Sandboxes still receive the URL whole.